On Team and Enterprise plans, an Owner or Primary Owner can limit the approval choices users have for Claude's Microsoft 365 connector, meaning the permission mode, tool permission, and scheduled task settings. On those plans Claude can also still ask before making a change, even when a tool is set to **Always allow** or the conversation is in **Auto**.